A sales assistant agent at a bicycle parts distributor updates customer records fine at first, then loses access to the CRM. Storing fresh tokens by hand revives it for a while, and then the failure returns.

The CRM's tools come from a Model Context Protocol (MCP) server that uses OAuth, with tokens in an `mcp_oauth` vault credential. In self-hosted Claude Managed Agents, the server needs to reach the OAuth token endpoint to refresh the access token. If that endpoint's hostname isn't allowed, the refresh can't happen, and the agent loses access when the token expires.

The fix is to list the token endpoint's exact hostname in the settings file, here `auth.example.com`, and apply the change:

```yaml
mcp:
  allowed_hostnames:
    - mcp.example.com
    - auth.example.com
```

An entry for a parent domain wouldn't work, because a hostname doesn't cover its subdomains.